Who drives the agent loop when an application uses Managed Agents on Claude Platform? The session does, and the SDK does not take that job over. What remains for the application is executing its own tools whenever the session makes a custom tool call. The Python, TypeScript and Go SDKs cover that remaining piece with a helper called the session tool runner. Like the rest of the tool runner, it has beta status on every Claude model, and its Managed Agents support is listed for Claude Platform on AWS and the Claude API.